# Decision Guide: Where Shared Knowledge Belongs in a Claude Code Monorepo

Claude Code offers several homes for knowledge that more than one package needs. Work through these questions for each piece of content.

**Do many directories in this repository use it?**
Write it as a skill, which is reference material Claude loads only when it is relevant to the task, and put it in the repository root's `.claude/skills/`. A skill at the root loads whichever directory a developer starts Claude from. PR conventions and a deploy checklist are typical candidates.

**Does it need its own version history, or must it work in other repositories too?**
Package it as a plugin instead of leaving it in the root `.claude/skills/`. A plugin is a versioned bundle of skills, hooks, and commands. A platform team owns it centrally, versions and updates it in one place, and can install it for everyone through managed settings. Skills delivered this way are named in the form `plugin-name:skill-name`, so they never collide with skills defined in individual directories.

**Is the need to find things in the code, and does the organization already run a code search or RAG index over the repository?**
Expose that index as a tool on an MCP server. Claude then queries the index instead of reading files directly.

| Situation | Use |
| :- | :- |
| Procedure shared by many directories of one repository | Skill in the root `.claude/skills/` |
| Shared skills with separate versioning or cross-repository use | Plugin |
| Existing code search or RAG index | MCP tool |